**How do I find out why Claude Platform OAuth rejects my app with `invalid_client`? I assumed the Console history logs every failed attempt, but my failed revoke call isn't there.**

The history has a gap for that endpoint. At the pushed authorization request (PAR) and token endpoints of Claude Platform OAuth (beta), `invalid_client` means the client ID isn't known or the client assertion, the short-lived JWT your identity provider signs, failed a check. For those, your app's **Client authentication history** in the Claude Console names the check that failed.

The revocation endpoint, `https://auth.claude.com/v1/oauth/revoke`, also answers `invalid_client` when it can't authenticate your app, but the history doesn't record that endpoint. There, compare the assertion with the required client assertion claims yourself.